**What is Agent Proxy in Claude Tag, and do we have to run it ourselves?**

Agent Proxy is the network boundary between a Claude Tag sandbox (the isolated environment where Claude works on a Slack thread's task) and everything outside it. When the work needs an external system, such as a data warehouse, the outbound request crosses Agent Proxy. The proxy compares it with the rules an admin configured, then decides two things: whether the request proceeds, and which credential, if any, travels with it. For Anthropic-hosted environments, Anthropic runs Agent Proxy, so you don't operate it. A self-hosted Agent Proxy also exists, which an organization runs in its own network, and it is separate from the one Anthropic runs.